**Q: I'm brand new to this and my way of improving Claude prompts is basically random fiddling. Is there an actual sequence of steps I could follow?**

There is. Claude Academy's course Claude with Google Cloud's Vertex AI teaches a prompt engineering cycle of five steps:

1. **Set a goal.** Define what you want the prompt to accomplish.
2. **Write an initial prompt.** Create a basic first attempt.
3. **Evaluate the prompt.** Test it against your criteria.
4. **Apply prompt engineering techniques.** Use specific methods to improve performance.
5. **Re-evaluate.** Verify that your changes actually improved the results.

Steps 4 and 5 form a loop that you repeat until you are satisfied with how the prompt performs.